**Do I need to be an admin to fix something Claude Tag has remembered wrong in our channel?**

You don't. Anyone in the Slack channel can save, read, and correct Claude Tag's channel memory by talking to Claude directly in that channel. Start by asking what it has saved:

```text
@Claude what do you remember about this channel?
```

Then tell it to update or forget the entry that is wrong.

An Owner in your Claude organization has a second route: they can view, edit, or delete the memory files of a workspace and its channels. For example, if workspace-wide notes saved from a formerly public channel shouldn't stay shared, an Owner is the person to ask to delete them in Claude Tag admin settings.